REPL state persistence in Claude's code sandbox depends on programmatic tool calling, the ability of sandbox code to call a request's other tools. One model that supports the Claude API code execution tool has neither feature. It still accepts `code_execution_20260120` and `code_execution_20260521` as tool types, yet under either it behaves like `code_execution_20250825`. That model is Claude Haiku 4.5, with the ID `claude-haiku-4-5-20251001`.